The Better Stack plugin for Claude is an entry in the Claude plugin marketplace on claude.com. Its listing describes it as "observability for AI agents" and names five areas that it covers: logs, metrics, dashboards, uptime and incidents. The address shown on the listing is mcp.betterstack.com, and the marketplace page carries an "Add to Claude" link.